**Copy the issuer value from the token itself**

Darnell, a site reliability engineer, is about to register his company's identity provider with Anthropic from memory. He recalls the address as `https://sso.example.com`, but a decoded sample token from the provider shows a longer value:

```json
{ "iss": "https://sso.example.com/workloads" }
```

The difference matters. In the Claude API's workload identity federation, a federation issuer is the record of an external identity provider that the organization trusts. Its `issuer_url` is the value Anthropic compares with the `iss` (issuer) claim of each incoming JWT, the signed token, and the match must be exact. The shorter address would not match his tokens.

Darnell therefore copies the claim character for character into his request to `POST /v1/organizations/federation_issuers`, made with an `org:admin` OAuth access token:

```json
{
  "issuer_url": "https://sso.example.com/workloads",
  "name": "company-sso"
}
```